**Who delays a call until it is allowed?**

Responsibility for delaying a call depends on the kind of tool. For a custom tool, your own client must keep the call on hold up to the moment you permit it. For a call that requires confirmation, execution begins only after you allow it. That second rule comes from permission policies, which Claude Managed Agents (beta) applies call by call to the scripts that an agent runs with async tools.